"Is the work actually finished?" is the question Ngozi, a QA engineer, wants asked whenever Claude Code stops. She tried writing a script for it, but her criteria are judgment calls that are far easier to state in a sentence than in code.

Prompt-based stop hooks in Claude Code suit this. They are stop hooks written as a prompt that a model evaluates, and Claude Code 2.0.30 added them on October 30, 2025. Ngozi can express her check in words instead of scripting it.

She also cares which model makes the evaluation. Claude Code 2.0.41 (November 14, 2025) added a `model` parameter to prompt-based stop hooks, allowing users to specify a custom model for hook evaluation. On versions from 2.0.30 up to that release she has the prompt-based hook without the parameter, so she checks `claude --version` before setting `model`.